One specific version of a skill is addressed by `/v1/skills/{skill_id}/versions/{version}`. Although the skill ID appears first in that path, the Anthropic Python SDK reverses the order: pass the version first and supply `skill_id` by keyword, because it cannot be given positionally. A GET returning a `SkillVersion` is `client.skills.versions.retrieve`, and a DELETE returning a `DeletedSkillVersion` is `client.skills.versions.delete`.

```python
client.skills.versions.retrieve(version, skill_id=skill_id)  # SkillVersion
client.skills.versions.delete(version, skill_id=skill_id)    # DeletedSkillVersion
```